An engineering lead at a logistics company has to tell her team which official Model Context Protocol (MCP) add-ons are settled and which may still change. The repository names all start with `ext-`, so they give her no hint.

SEP-3392 (Extension Lifecycle), a Final MCP process proposal created 2026-09-25, answered this by assigning each existing extension repository a maturity stage:

| Repository | Stage | Specification directory |
| - | - | - |
| `ext-apps`, `ext-auth` | Stable | `specification/stable/` |
| `ext-skills`, `ext-tasks`, `ext-server-card` | Beta | `specification/beta/` |

No repository was renamed, so she reads the stage from the directory. Beta extensions may make breaking changes with only Extension Maintainer approval. A Stable extension's behavior changes only with a new core protocol revision. The table records the stages at Final, and the extensions page on the MCP website lists each extension with its stage.